**Reading a model's allowed fallbacks programmatically**

*I'd rather not hardcode which Claude models can take over a refused request. Is there an endpoint? I queried the Models API with a `fallback-credit` beta and saw nothing relevant.*

The Models API is the right place, but it needs a different beta. Send a `server-side-fallback` beta with your request to `beta/models`, and the permitted fallback models come back in `beta_model_info.allowed_fallback_models`. When the only beta on the request is `fallback-credit`, the field is omitted, which matches what you saw. The lookup works on the Claude API, Claude Platform on AWS, and Claude Models on Google Cloud (Anthropic managed).